To get a tool executed under the Model Context Protocol (MCP), the MCP client tells the MCP server which tool to run and which arguments to use, then receives whatever the tool produces. The MCP specification defines a message type for each direction of this exchange. The client's instruction is a CallToolRequest, and the server's reply carrying the results is a CallToolResult.